A draft support ticket from a scuba certification quiz app reads, in full, "backup model didn't kick in yesterday afternoon." A teammate asks what else to attach before sending it.

The app uses server-side fallback, the beta Claude API feature (header `server-side-fallback-2026-07-01`) that retries a refused request on another model. When asking support for help with it, send two things: the request ID and the `stop_details` from the response. Having the app log both for each refused request means they are ready when a ticket is needed.

Reading `stop_details` and `usage.iterations` first may settle the question without a ticket. A `fallback_message` entry shows that a fallback model ran and also declined, which calls for rephrasing the request. A `recommended_model` that names a model means that model was rate limited or overloaded.